**The ORTEX plugin for Claude is only short-interest data, right? I'd need something else for earnings dates or ETFs.**

No, it covers more than that. Short interest leads the ORTEX plugin for Claude, but the marketplace listing names several other kinds of data as well. These are options data, stock scores and peers, fundamentals, prices, earnings and macro calendars, US Congress trades and ETF data. Both of the things you mention are on that list: earnings calendars and ETF data are offered by the same plugin that reports how heavily a stock is shorted.